**Questions and Answers: Edge Cases in the Business Pulse Skill**

The business-pulse skill is part of Anthropic's small-business plugin. It instructs Claude to build a one-page snapshot, the pulse, from an owner's connected tools.

*What happens when a data source comes back empty?*
The metric is marked "n/a" explicitly. The skill forbids inventing or estimating numbers to fill the gap.

*Does the owner see connector errors while reading?*
They are not raised mid-pulse. Claude logs them to the appendix so the pulse leads with what was delivered. Claude also does not ask permission before pulling data once the skill is invoked.

*What if a figure has no earlier period for comparison?*
The field stays and reads "(no prior baseline)". The skill regards a number without a comparison as a missed insight, so each figure carries a delta against the prior period where available, including a week-over-week delta on the cash balance.

*Can QuickBooks totals be copied from the summary object?*
The skill warns against trusting it. Expenses, margin and accounts payable (AP) aging buckets come from the rows or the detail call, with `shared/quickbooks-report-traps.md` as the reference.

*Is every failed payment flagged as a risk?*
Only failed or pending PayPal, Square or Stripe transactions above the threshold in `reference/thresholds.md` are flagged, and that threshold is 200 in the business's currency.

*Which emails count as risks?*
Threads marked urgent qualify, as do those containing "escalation," "complaint," "cancel," or "refund."

*What if the owner prefers Notion or Canva but has not connected it?*
Claude delivers the visual HTML artifact and explains why. When connected, Notion receives a page at a named destination without overwriting anything, and Canva receives a new Canva Doc each run, named with the date, with tables converted to lists. A docx or md preference produces the same content as a DOCX or markdown file.